**Is the Files API only for fetching Skill results?**

*So far I've used it just to download what an Agent Skill produced. Now I want the Word Skill to revise a draft we wrote ourselves. Is that a different mechanism?*

The same Files API handles it, because it works on both ends of an Agent Skills workflow.

For input, upload your draft with the Files API, then reference the uploaded file in your Claude Messages API request with a container upload block. That gives the Skill, here the Anthropic `docx` Skill, the file to work on.

For output, the response lists a `file_id` for each file the Skill created, inside the code-execution tool result blocks. Download by that ID, which in the Python SDK is `client.files.download(file_id=file_id)`.